**Q: Can Claude Desktop's EDR install telemetry show me which package was used and who signed it?**

It shows what Claude's virtual machine says about the EDR (endpoint detection and response) package. Both the completed and failed install events can carry:

- `edr_vendor_id`: the vendor the VM says signed the package (for `switched_off` with reason `vendor_blocked`, the vendor you configured).
- `edr_vendor_verified`: whether the VM says a signature check backs that ID.
- `edr_package_sha256`: the SHA-256 of the VM's copy.
- `edr_root_kind`: the VM key list that matched the signature, `production` or `test`.

Only the completed event adds `edr_signature_expires_epoch_s`, the signature's expiry according to the VM, in Unix seconds. Since root in the VM can report anything, these values are claims, not proof.